**Could a developer signed in to our Claude apps gateway send Claude Code telemetry somewhere else by exporting their own `OTEL_EXPORTER_OTLP_ENDPOINT`?**

No. Developers signed in to the Claude apps gateway through `/login` can't redirect exports with their own OTEL configuration, for two reasons.

First, Claude Code applies the variables the gateway pushes at the managed tier, so each one overrides whatever the developer sets locally for it. Second, with OTLP/HTTP export enabled, the CLI ignores any locally configured endpoint, whether or not the gateway pushed the telemetry variables.

Exports therefore go to the gateway, which relays them to your `telemetry.forward_to` destinations. The exception is under administrator control: a managed policy can name your collector as the endpoint, and sessions then export straight to it.